A conference organizer putting together a panel on enterprise AI wants a first-hand account from a large developer-tools company of how it tests and adopts a frontier model. One such account is "Securing the frontier: How JetBrains evaluates and deploys Claude Fable 5," an interview Anthropic published on claude.com on August 13, 2026. The person interviewed is Vladislav Tankov, introduced both as JetBrains Agent Systems CTO and as CTO at JetBrains. The conversation takes up three things the organizer cares about: how JetBrains evaluates new models, when Tankov's team chooses Claude Fable 5, and how he thinks about safeguards and data retention when working with frontier models.